Ravi's team reaches Claude through their AWS account. He copied a command for viewing a skill's revisions that targets `api.anthropic.com` with a bearer key, but what he holds are AWS access keys and a session token.

On Claude Platform on AWS, List Skill Versions (from the Claude API beta reference) goes to a regional AWS host, is signed with SigV4, AWS's request-signing scheme, and includes a workspace header:

```bash
curl https://aws-external-anthropic.$AWS_REGION.api.aws/v1/skills/$SKILL_ID/versions \
    -H 'anthropic-version: 2026-10-21' \
    --aws-sigv4 "aws:amz:$AWS_REGION:aws-external-anthropic" \
    --user "$AWS_ACCESS_KEY_ID:$AWS_SECRET_ACCESS_KEY" \
    -H "x-amz-security-token: $AWS_SESSION_TOKEN" \
    -H "anthropic-workspace-id: $ANTHROPIC_AWS_WORKSPACE_ID"
```

The region appears in both the hostname and the signing string. Ravi's key pair goes in `--user`, his session token in `x-amz-security-token`, and his workspace ID in `anthropic-workspace-id`.